**Do I need to inject my own IDs to trace a citation?**

*I was about to prefix each document with "DOC-17:" so I can tell which one Claude cited. Is that the usual trick?*

You can skip it. Each citation from the Claude API's citations feature carries a document index identifying its source. The index counts from 0 across the list of all documents in your original request, spanning all messages, so index 0 is the first document you sent and index 3 is the fourth. Keep your own IDs in a list with the same order and look them up by position. For custom content documents, where you supply the content blocks yourself, the citation also gives a 0-indexed block range that corresponds to the original content list you provided.